Physicians, nurses and therapists appear in the same CMS registry as hospitals, clinics and pharmacies, and the entries number in the millions. Individual providers carry the label NPI-1, while organizations carry the label NPI-2, where NPI means National Provider Identifier. To search both kinds of US provider from Claude, a user relies on the NPI Registry connector.